**Q: I could ship one `manage_files` tool in my local MCP server, but I suspect separate tools for reading and writing are safer. True?**

True. The security reference of the `build-mcpb` skill, in Anthropic's `mcp-server-dev` plugin, recommends being read-only by default and splitting read and write into separate tools. It gives two reasons. Most workflows only need read, and a read-only tool can't be weaponized into data loss, no matter what Claude is tricked into calling it with.

Its example layout looks like this:

```
list_files   ← safe to call freely
read_file    ← safe to call freely
write_file   ← separate tool, separate scrutiny
delete_file  ← consider not shipping this at all
```

The two read tools can be called freely, writing gets its own scrutiny, and deletion is something to consider leaving out entirely.